Which account can Claude act on when it works with a customer context platform like Faraday? Only the one the user signed in as: the marketplace listing says that each tool is confined to the authenticated Faraday account and that calls run over Faraday's own first-party API. This account limit is the listing's description of the Faraday connector, available in the Claude marketplace.